Why does a gateway that was configured with correct Claude API limits later enforce the wrong ones? Anthropic adjusts limits, and a number fixed in code or configuration doesn't follow the change. The remedy is to have the gateway or proxy load the limits when it boots and refresh them periodically while it runs. The current values come from the Rate Limits API, a part of the Claude Platform Admin API.